**Q: New MCP contributor here! Can I sign up with the Governance group to get matched with a mentor?**

There is no matching scheme to sign up for in v0.1 of the group's charter. The MCP Governance Working Group encourages mentorship as a culture across the Model Context Protocol project, and the charter says specifically that this is not a formal pairings program in v0.1. The group's related job is stewarding practice for movement across the tiers of the contributor ladder, the structure through which people advance in the project. It does that in coordination with SEP-2148, a proposal in MCP's SEP process. Structural changes to the ladder itself are a separate matter and require Core Maintainer approval.